Files that a user never read can turn into live Claude Managed Agents resources if the `ant` CLI is pointed at a whole folder. Given `.` or a directory, the CLI walks it and creates anything shaped like a resource, for example the `agents/*.md` and `skills/*/SKILL.md` files of a Claude Code plugin in the same repo. For an agent called `changelog-writer`, the safe form spells out both paths that were just written, as arguments to `ant apply`:

```sh
ant apply agents/changelog-writer.md environments/changelog-writer.yaml
```